# Worked example: checking a gateway pilot, and what the check doesn't prove

An administrator named Priya manages Claude Code from the Enterprise Admin Console. Her **Connection** page points to a gateway, developers sign in to that gateway through the company's identity provider, and she filled in **OTLP endpoint** so that telemetry goes to an OpenTelemetry collector. She asks one pilot developer, who has signed in to the organization and to the gateway, to start `claude` and run `/status`.

Priya reads three rows:

- **Anthropic base URL** shows her gateway's address. She also confirms that no row describes the connection with the words `isn't used`.
- **Gateway sign-in** shows the developer's sign-in name together with the host of the identity provider. Had Claude Code been signing developers in to a cloud provider instead, she would have looked for `signed in` in the **Google Cloud sign-in** or **Microsoft Foundry sign-in** row.
- **Telemetry** shows her collector's host followed by `(set by your organization)`, along with the content that Claude Code sends.

All three match what she configured, so the settings apply for this developer while signed in.

Her manager then asks whether every developer is now bound to the gateway. Priya answers that they aren't. The console can't require the sign-in on its own, and the settings that Claude Code applies at sign-in are a client-side control, not a security boundary. A developer who signs out, or who never signs in at all, can go on using Claude Code in the terminal and in VS Code with their own provider, Claude login, or API key. For that developer, none of Priya's console settings apply. Requiring the sign-in takes managed settings deployed on the developer's computer.